**Q: Claude Code showed me a message about a skill ending in "because it's from a known malware source". I've been searching for a standard fix and can't find one. What should I do?**

Go back to the message itself, since it carries the fix. When Claude Code reports `because it's from a known malware source`, the step to take is the one written in that message, so read the full text and follow it. This wording can appear for a skill, a plugin, or a folder, and the approach is the same in all three cases: do what the message tells you to do.